**Q: I'm new to the TouchDesigner plugin for Claude. I see a skill named td-colab, and I'm guessing it makes Claude build things automatically alongside me. Correct?**

It does close to the opposite. The td-colab skill in the TouchDesigner plugin sets a collaborative mode, and its description addresses Claude directly: "you're a thinking partner in TouchDesigner, not a builder." The role it assigns is thinking through the work with you. The description gives two moments for loading it. The first is when Claude is sliding into auto-building, and the second is when Claude needs to reset the collaborative frame.